An IT administrator at a regional furniture chain is preparing a workstation for a contractor who will try out a sample customer chat app. Before handing over the machine, he needs to know which runtime version to install and which library the app uses to talk to Claude.

The app is the Claude Customer Support Agent, a quickstart in the `customer-support-agent` directory of Anthropic's anthropics/claude-quickstarts repository. Its README states that it requires Node.js 20 or later, so a machine with an older Node.js release falls below the stated requirement. The app uses the Anthropic TypeScript SDK, published as the package `@anthropic-ai/sdk`, at version v1.x. Once Node.js 20 or newer is in place, the contractor installs the project's dependencies with:

```
npm install
```